**I typed the wrong `organization_id` on my first apply of the EFS bucket Terraform. How do I correct it?**

A plain re-apply with the new value stops without changes. The Terraform file for Claude Platform's Enterprise Frontier Safeguards (EFS) customer-held S3 bucket stores the first apply's external ID, built from `organization_id` and any `user_profile_id`, in `terraform_data.first_external_id`. Different ids would rename the roles and cut off Anthropic's access, so the file blocks them.

To change the ids on purpose, pass the new values with `-var` and replace that resource:

```bash
AWS_REGION=us-east-1 terraform apply -var "bucket_name=<bucket name>" \
  -var "organization_id=<organization id>" -var "region=us-east-1" \
  "-replace=terraform_data.first_external_id"
```

Use the region you applied in, and include `user_profile_id` if the bucket has one. This replaces the roles: once "Test setup" has passed in the Claude Console, Anthropic can then no longer reach the bucket.